**Where to manage a Claude Tag bundle's domains in TypeScript**

Adding a domain to a Claude Tag bundle, reading one back, changing it, listing all of them and removing one are the five domain operations that the Anthropic TypeScript SDK supports. All of them live in one beta namespace, reached from the SDK client through `beta`, then `organization`, `claudeTag`, `bundles` and finally `domains`:

```ts
client.beta.organization.claudeTag.bundles.domains
```

The matching method names on it are `create`, `retrieve`, `update`, `list` and `delete`.